While exporting a conversation from a genealogy app for Mac, the developer notices pieces of Claude's reply that contain no text at all. She nearly filters them out, though her users have asked to see where each online lookup took place.

Those pieces are the lookups. In Claude for Foundation Models, the beta Swift package for Apple's Foundation Models framework on iOS, macOS, visionOS and watchOS 27 (beta), each server tool call, such as a web search run on Anthropic's infrastructure, is an empty text segment in a `Transcript.Response` entry. The entry's `claudeServerToolActivity(for:)` method returns a `ClaudeServerToolActivity` for such a segment and `nil` for any other:

```swift
for case .response(let entry) in session.transcript {
  for segment in entry.segments {
    if let activity = entry.claudeServerToolActivity(for: segment) {
      if case .webSearch(let search) = activity.content { print("Looked up \(search.query)") }
    } else if case .text(let text) = segment {
      print(text.content)
    }
  }
}
```

Matching `.webSearch` on `activity.content` gives access to `search.query`.